**Q: How do ordinary Rakuten employees actually hand work to the company's Claude agents? Is there a special app?**

Rakuten connected the agents it built on Claude Managed Agents to three tools: Slack, Microsoft Teams and the company's own Kanban-style task system. Yusuke Kaji, Rakuten's General Manager of AI for Business, explained to Anthropic that users create tasks and assign them to agents there, and that the workspace and the artifacts are shared with colleagues. To keep the uses apart, Rakuten relied on a platform feature: Kaji said that Managed Agents' support for multiple environments let the company create a separate workspace for each of these use cases.